**Is fallback after a classifier refusal offered for Claude on Google Cloud?**

Fallback is offered on both sides, client and server, and fallback credit is there as well, though all three are beta. They sit under classifier refusals, a feature that has no beta label itself, and streaming refusals are likewise unmarked. A team looking for the Safety Cases API or safeguards for customer traffic finds them under Enterprise Frontier Safeguards, which is beta along with those two items. The platform in question is Claude Models on Google Cloud (Anthropic managed), where Google Cloud handles access and billing for the Anthropic-run Claude API. Feature pages list the supported models.